A single `busy = True` flag is how a museum's archive-tagging tool remembers that its agent has a large batch under way, and the flag can't tell two batches apart. In a Claude Managed Agents (beta) session with dynamic workflows, each such batch is a workflow run with its own ID, and no endpoint lists runs, so the client keeps a set of the open ones from the session's events.

```python
open_runs: set[str] = set()
for event in stream:
    match event.type:
        case "workflow_run.created":
            open_runs.add(event.workflow_run_id)
        case "workflow_run.status_ended":
            open_runs.discard(event.workflow_run_id)
```

TypeScript clients do the same with `const openRuns = new Set<string>()`, calling `openRuns.add(event.workflow_run_id)` on creation and `openRuns.delete(event.workflow_run_id)` on ending. Leave the ID in the set on a `workflow_run.error`, because that event is not the end of a run.